**Canonical JSON in Access Transparency leaves**

Canonical JSON is the serialization that follows the version byte in each leaf, the record of one event in the Access Transparency transparency log. The log is in beta and is read through the Claude Compliance API. Following RFC 8785, object keys are sorted, insignificant whitespace is absent, and string escaping is minimal. No numbers appear anywhere in the leaf. Nested objects are sorted too:

```
{"id":"msg_01HXAMPLE12345678","parent":null,"type":"message"}
```